Table 2 in Task 5 (Report Assembly) of the initiating-coverage skill is the full income statement. The skill ships in the equity-research plugin of Anthropic's anthropics/financial-services repository. To produce the table, Claude is instructed to read the entire `Income Statement` tab of the financial model workbook and extract all line items, 40-50 rows in total. Its columns cover the historical years 2020A-2024A and the projected years 2025E-2029E, and it includes all margins and growth rates.